Admin API key endpoints, such as List API Keys and Retrieve API Key, serve organization admins on Claude Platform who want to handle API keys through automation. Their responses represent a key's secret with a partly hidden hint. The full secret is never returned by these endpoints. The Admin API also reports a key's `status`: `"active"` after re-enabling, `"inactive"` for a disabled key, and `"archived"` for a deleted key, which still shows up in List API Keys.